Thinking text that starts out detailed and then becomes more condensed is expected from four models on the Claude API: Claude Haiku 4.5, Claude Opus 4.5, Claude Sonnet 4.6, and Claude Opus 4.6. An interface that shows this text also has to allow for two delivery patterns, since the model determines whether it flows during the reasoning or comes once the reasoning is finished. Both traits belong to thinking summaries, which `display: "summarized"` returns.